**I was about to set up a Google Ads MCP, then one for Meta, then one for TikTok. With Ads by Markifact I'd still need all three, right?**

Not according to the plugin's listing in the Claude marketplace. Markifact describes Ads by Markifact as "One ads MCP in place of a separate Google Ads MCP, Meta Ads MCP and TikTok Ads MCP". In other words, the plugin is presented as a single ads MCP that stands in for three platform-specific ones. Someone advertising on Google, Meta and TikTok would, on Markifact's description, use this one plugin in Claude to reach all three platforms instead of setting up an MCP for each.